**Inherited a script that reads cost and usage from the Claude Enterprise Analytics API. What's the status of those endpoints, and what key do they need?**

Those cost and usage endpoints are legacy. They take an Analytics API key and are available to Claude Enterprise (claude.ai) organizations. A Claude Console organization can't call them, so the script can't be pointed at a Console organization. Be careful not to confuse them with the similarly named Usage and Cost Analytics API. That is a separate API, in beta, which Claude Enterprise organizations also call with an Analytics API key and which Claude Console organizations call with an Admin API key or another Admin API credential.